Autocomplete offers nothing called "token" when the developer of a board-game rules helper tries to build an Amazon Bedrock client. The project has a Python indexer and a TypeScript chat server, and both must use the single bearer token he was issued in place of AWS credentials.

In the Anthropic Python and TypeScript SDKs, the token belongs in the API key option of `AnthropicBedrock`, next to the region.

```python
from anthropic import AnthropicBedrock

client = AnthropicBedrock(api_key="your-bearer-token", aws_region="us-west-2")

message = client.messages.create(
    model="us.anthropic.claude-opus-4-6-v1",
    max_tokens=1024,
    messages=[{"role": "user", "content": "Hello!"}],
)
```

```typescript
import AnthropicBedrock from "@anthropic-ai/bedrock-sdk";

const client = new AnthropicBedrock({
  apiKey: "your-bearer-token",
  awsRegion: "us-west-2"
});
```

After that, `client.messages.create` works as usual in both languages against the `bedrock-runtime` endpoint. For Claude Opus 4.6 and other models numbered 4.6 or lower, he installs `pip install -U "anthropic[bedrock]<2"` and `npm install @anthropic-ai/bedrock-sdk@0`, the last major versions before API version `2026-10-21`.